The lifetime of a Claude Developer API key is fixed at creation. Once the key exists, you can neither lengthen nor shorten the duration you selected. That choice is made after clicking **Create key** on the API keys page of the Claude Console, where the setting that controls it is labeled **Expires**.